After a Claude API call returns, its headers answer two questions about the credential that was used. The organization that owns the credential is identified by `anthropic-organization-id`. The workspace that the credential resolved to appears as an ID like `wrkspc_01AbCdEfGhJkLmNpQrStUvWx`, and it is reported for the organization's default workspace as well as for any other. Read that workspace ID from the `anthropic-workspace-id` response header.